To run a single test file while working on the `anthropic` Ruby gem, a contributor passes its path to rake, filling in the `…`:

```sh
bundle exec rake test TEST=test/anthropic/…_test.rb
```

The whole suite goes through `./scripts/test`, which also starts a mock API server, `./scripts/mock`, that requires Node. Installing the bundle is the job of `./scripts/bootstrap`. To reproduce CI's lint before a push, the CLAUDE.md guide of anthropic-sdk-ruby points to `./scripts/lint`, which it describes as exactly what CI runs.